Which recent launches were ready to turn on, and which admin settings come with them, was one question Anthropic said a November 2026 webinar would answer. Two more announced topics were the changes across Claude apps, enterprise controls and the Claude Platform, and the location of setup guides for everything covered. The webinar was titled "Claude Rearview Roadmap Review: November 2026".